**An `allow` confirmation is not a start signal**

`"result": "allow"` in a `user.tool_confirmation` event approves a call whose `evaluated_permission` was `ask`. In a Claude Managed Agents session with async tools, where the agent stays active while calls are open, sending it does not yet clear a custom tool to run. The client starts the tool when the server echoes the confirmation. With the Python SDK, where `call` is the tool-use event:

```python
client.beta.sessions.events.send(
    session.id,
    events=[{"type": "user.tool_confirmation", "tool_use_id": call.id, "result": "allow"}],
)
# do not start the custom tool here; start it on the server's echo
```